`claude_plugin_created`, `claude_plugin_updated`, `claude_plugin_replaced` and `claude_plugin_deleted` are the four activity types that track a plugin's lifecycle in Anthropic's Compliance API. They are listed by `GET /v1/compliance/activities` and record that a plugin was created, updated, replaced or deleted. All four define `plugin_id` and `plugin_name`. Both fields are optional and nullable strings, so code that reads these activities has to handle a missing or null value.